A team built a neighborhood events finder on the Messages API and is now prototyping the same idea on Claude Managed Agents. They go looking for the place to switch on internet lookups in the agent and to copy over their limit of five searches.

The two products handle Claude's web search differently. In the Messages API, the developer opts in by adding a tool named `web_search` to the request's `tools`. Settings such as `max_uses` (a cap on searches), domain lists and `user_location` (for localized results) sit on that tool, as in this JSON definition:

```json
{
  "type": "web_search_20250305",
  "name": "web_search",
  "max_uses": 5,
  "allowed_domains": ["example.com"]
}
```

In Managed Agents, nothing has to be switched on, since web search is part of the agent toolset by default. It comes without `max_uses`, `citations` or `cache_control`, so the five-search cap has no `max_uses` setting to move to.